ZDR (zero data retention) eligibility applies to the memory tool on Claude Platform, the feature through which Claude 4 and later models keep files between conversations. The tool is eligible, with one caveat: restrictions apply to Covered Models. Its memory storage is client-side, meaning the developer's application holds the files and the developer controls data retention for them.